`audit.jsonl`, the audit log that Claude Desktop on third-party (3P) writes for each Claude tab session running on the device, lasts only as long as its session. The app deletes the file when the session is deleted, and by default a session stays until the user deletes it. An administrator who needs to retain an audit trail should use the app's OpenTelemetry export, which sends data to the organization's own collector.